The Compliance API works with two types of key. Compliance Access Keys are created in claude.ai by a primary owner or an organization owner. Console Admin API keys are created in the Claude Console by an organization admin. Which of the two an organization creates is determined by the Claude product that the organization uses.